Printing Claude's answer about a stored PDF takes a type check, since the reply arrives as a list of content blocks and the loop prints only those of type `"text"`. The Python program below uploads with the Files API and queries `claude-opus-5-6`; it needs Anthropic SDK 0.124.0 or later and sends no beta header.

```python
import anthropic

client = anthropic.Anthropic()
uploaded = client.files.upload(
    file=("report.pdf", open("report.pdf", "rb"), "application/pdf"),
)
response = client.messages.create(
    model="claude-opus-5-6",
    max_tokens=16000,
    messages=[{
        "role": "user",
        "content": [
            {"type": "text", "text": "Summarize the key findings in this report."},
            {"type": "document", "source": {"type": "file", "file_id": uploaded.id}},
        ],
    }],
)
for block in response.content:
    if block.type == "text":
        print(block.text)
```

The call doing the asking is the Messages API's `client.messages.create`.